MYOB and Xero are two of the ledger connectors in Anthropic's Small Business plugin. According to the plugin's connector map, MYOB holds P&L, AR and AP (receivable and payable) balances, sales totals and payment terms. It has no bank or cash balances, no vendor or payee detail and no customer email addresses, so a skill that needs those asks the owner or uses another source, and says so. Xero holds P&L, bank transactions, bills, invoices, aged receivables and the organisation record, and its bill and invoice attachments are visible.